A platform engineer named Tomás had put an `inference_geo` value in the `CLAUDE_CODE_EXTRA_BODY` environment variable for his team. He wanted to know whether Claude Code's small side requests, the ones that write a short status line or name a background session, carried that value too.

Claude Code 2.1.354 (December 21, 2026) settled this. It changed status summaries and `--bg` names to send an `inference_geo` that is set in `CLAUDE_CODE_EXTRA_BODY`.

One condition affects which model handles those requests. If the small model, the one given by `ANTHROPIC_DEFAULT_HAIKU_MODEL`, is Haiku 4.5, the summaries and names use the session's model instead. Tomás keeps his existing variable, runs `claude --version` to confirm that the team has 2.1.354 or later, and checks whether the small model is Haiku 4.5 so he knows which model those requests go to.